Beta headers are the means of accessing beta features on the Claude API. Three of its APIs are in beta: the Agents API, the Sessions API and the Environments API. Six others stand outside the beta list, namely the Messages, Message Batches, Token Counting, Models, Files and Skills APIs.